**Sending a company sign-in token to Bedrock through a proxy**

Priya runs platform engineering at a logistics firm. Her team has a proxy in front of Bedrock that checks company sign-in tokens, and she wants Claude Desktop users to log in with their work accounts and reach it.

Claude Desktop v2.7032.0 (2026-09-22) added this option. The managed configuration key `inferenceCredentialKind` began accepting `external-idp` for two providers, the gateway and Bedrock. With that value, users sign in through the organization's OpenID Connect (OIDC) identity provider, and the resulting token is sent as the Bearer credential.

Priya sets `inferenceCredentialKind` to `external-idp`, describes the identity provider in `inferenceIdpOidc`, and chooses the sign-in flow in `inferenceIdpAuthFlow`. On Bedrock the token goes to a token-validating proxy, so she also sets `inferenceBedrockBaseUrl` to her proxy's address. The `external-idp` kind requires that URL on Bedrock.